Three agents cooperate in a film festival program builder: a coordinator calls a scheduler, and the scheduler calls a biography writer. The developer wants to know whose site rules count when the biography writer opens a page.

All of them count at once. In a multiagent session of Claude Managed Agents (beta, header `managed-agents-2026-04-01`), every domain list that applies to a thread is enforced together. An agent in the `predefined_agents` list of `subagents` is bound by three sets of per-tool lists:

- its own `allowed_domains` and `blocked_domains`
- the lists of any agent that called it
- the current lists of the agent that the session runs

For the biography writer, that means its own lists, the scheduler's, and the coordinator's present ones. Since `web_search` and `web_fetch` each carry a separate list, the developer should trace the chain once for each tool.